Per-participant audio never reaches a file in the Zoom plugin's Raw Audio Capture example for the Zoom Video SDK on Windows. A code comment raises the option of one file per user, but the implementation just writes the participant's name, obtained from `user->getUserName()`, to `std::wcout`, after bailing out when the data or user pointer is null. The method in question is `AudioCapture::OnUserAudio(AudioRawData* data, IZoomVideoSDKUser* user)`, whose body is:

```cpp
if (!data || !user) return;

// Process per-user audio
// Could write to separate files per user
std::wcout << L"Audio from: " << user->getUserName() << std::endl;
```